The header value `managed-agents-2026-04-01` identifies the beta that covers scheduled deployments in Claude Managed Agents, which run an agent on a recurring cron schedule. Three platforms support the feature, each with beta status: the Claude API, Claude Platform on AWS, and Claude Models on Google Cloud (Anthropic managed).